**Q: We run Gitea, and a sister team has Azure DevOps Server. Will Claude Code's `/ship` open pull requests there too?**

No. On Azure DevOps Server, Gitea, or GitLab served under a subpath, you open the pull request yourself. Commit on a branch other than the default branch, then push from your shell:

```bash
git push -u origin <branch>
```

Open the pull request on your host, and then type `/ship` at the Claude Code prompt, or `/steward` if Claude has already reviewed the change.

A watch, which is Claude's ongoing work on the pull request from your session, does less on these hosts. It can resolve conflicts and push, but it can't see checks or comments.